**Design note: an audit table for Claude Tag settings**

This tool lists each Slack channel's settings and their origins, using the Claude Tag API (beta, Claude Enterprise organizations only).

**Two reads per channel.** The `include_inherited` query parameter on `GET` requests fills both columns. The "stored" column uses `false`, where unset settings are `null`. The "effective" column uses `true`, where `enabled` and `guest_policy` always have a value.

**Origin column.** The `sources` field is always present. For the five settings other than instructions, an unset setting is `null` in the stored read and `{"type": "default"}` in the effective read. A set one names the object itself in the stored read and the supplying level in the effective read.

**Parsing by `type`.**

| `type` | ID to display |
| --- | --- |
| `slack_channel` | `slack_channel_id` |
| `slack_workspace` | `slack_workspace_id` |
| `slack_parent_channel` | `slack_channel_id` |
| `slack_grid_channel` | `slack`, holding Slack's `workspace_id` and `channel_id` |
| `slack_default` | None |
| `default` | None |

Two types share `slack_channel_id`, so the parser reads `type` first: `slack_parent_channel` refers to the channel from which a code channel was started. The labels must also separate `slack_default`, the organization's Slack defaults, from `default`, the built-in value. ID fields need no null handling.

**Instructions.** This source is a list, possibly empty, ordered from the broadest contributor. A stored read lists at most the channel or workspace itself. Since the list doesn't mark where one level's text stops, the tool shows per-level text from stored reads and sends users to claude.ai for the Slack defaults.